**Our eval runner for a Claude API app marks a case as failed whenever the run hits an infrastructure error. A fail is a fail, right? I'd call it a minor cleanup item.**

It is a high-severity flaw. Scoring infrastructure errors as failures is one of the problems likely to make an eval's numbers actively misleading, because the reported failures then mix two different things: cases the system under test got wrong, and cases where the scaffolding broke. A reader who uses that score to choose a model, prompt or configuration is reading partly about the infrastructure.

In an audit report, put this finding in the leading group, ahead of issues that only add noise or limit generality. Cite the file or function where the error gets scored, and offer one concrete change.